Case workers at a housing authority, none of whom write software, are being prompted to install Git on their Windows PCs, while the agency's three developers do need to work on code. Ben, the administrator, finds that the fleet runs a Claude Desktop version earlier than 2.9939.2.

On versions before 2.9939.2, every Code session in Claude Desktop needs Git for Windows. Ben has two options on those versions in a Claude for Government deployment. He can install Git on the devices whose users will work in Code, or he can turn **Code in Claude Desktop** off under Product availability so that users are not prompted to install Git. From 2.9939.2 onward the requirement is narrower: Git for Windows is needed by Code sessions that use a Git worktree and by hooks written for Bash.